Priya administers desktops at a marketing agency that is halfway through a rebrand. She wants staff to keep asking Claude for slide decks and wireframes, but the old brand templates shouldn't be applied to new conversations while the new look is unfinished.

In Claude Desktop on third-party (3P), those templates are design systems: brand and style templates that Claude follows when it creates designs and slides. They have their own off switch, separate from the Design and Slides features. Priya sets `artifactsDesignSystemsEnabled` to `false` and leaves the Design and Slides keys on:

```json
{
  "artifactsEnabled": true,
  "artifactsDesignEnabled": true,
  "artifactsSlidesEnabled": true,
  "artifactsDesignSystemsEnabled": false
}
```

The `artifactsDesignSystemsEnabled` key requires Claude Desktop 19.9903.0 or later, so she checks the agency's installed version first. Nothing is deleted, and conversations that already use a design system keep it.